**Scoping note: what Linked billing asks of an authorization flow**

Suppose a team already has a browser-based OAuth flow and now wants customers to pay for their own Claude API usage through Linked billing in Claude Platform OAuth. The service is in beta, so the estimate should allow for changes to endpoints and parameters. Four items need attention.

First, the flow gains a step that runs before the browser moves. Pushed authorization requests (PAR, RFC 9126) are required for Linked billing. The back end posts the authorization parameters to `https://auth.claude.com/v1/oauth/par`, and the `request_uri` it gets back is what the browser redirect then uses. A used or expired `request_uri` leads to an error page with no redirect, so each new attempt starts with a new PAR.

Second, PKCE is not specific to billing. RFC 7636 with the `S256` method is required on every authorization request. At the code exchange, a code that doesn't match the `code_verifier` returns `invalid_grant` and is used up.

Third, decide whether the product needs a refresh token. A connection, the record of a link to the app, gets an access token from `auth.claude.com`. The refresh token is returned with `offline_access`.

Fourth, list what must exist in the company's own Claude organization, its organization account with Anthropic: the OAuth app, a user profile standing for each customer, and the operator service account. That last one is the non-human account under which the back end authenticates when it bills a customer. The customer's Claude organization is the second party, and the connection ties it to the matching user profile.